**I'm logged in to everything in my normal browser. Why does Claude's side browser act like it doesn't know me?**

The built-in browser in Claude Desktop is separate from your own browser. Claude doesn't see logins from your own browser there unless you choose to import them.

You can sign in to each site inside the built-in browser, or open the browser panel's **⋮** menu and select **Import cookies**. Import works from Chrome, Edge, Brave, Chromium, or Firefox on macOS and Linux (beta), and from Firefox on Windows. Safari isn't supported, and on Team and Enterprise plans an owner can turn import off. Be selective, because accounts you sign in to in the built-in browser stay available to Claude for future tasks.